**`EnvironmentWorker` and the session tool runner: the 325-second limit**

`EnvironmentWorker` and the session tool runner are SDK helpers that run tools for a Claude Managed Agents session. With async tools (beta), tools other than `bash` and MCP tools have a limit of 325 seconds when either helper runs them, in the latest version of the SDK. A custom tool call that your code answers without either helper has no time limit of its own.